A travel planning app hands itinerary research to an autonomous agent, and the job involves many web lookups. The developer doesn't want users staring at a spinner, so he needs a way to pass in the request and show progress as it arrives.

Claude Managed Agents (beta) handles this with events, the messages exchanged between an application and the agent. They include user turns, tool results and status updates.

After starting a session, which is a running agent instance in an environment, the app sends the traveler's request as a user message event. Claude then runs tools autonomously, and results stream back through server-sent events (SSE). The app reads that stream and displays updates while the research continues. Because the harness is managed, the developer doesn't write an agent loop or a tool execution layer to keep the work moving.